Open is the first step in the default workflow of `/pdf-viewer:annotate`, the collaborative annotation command in Anthropic's PDF Viewer plugin. In this step Claude is told to call the `display_pdf` tool to bring the PDF up in the interactive viewer. There is one alternative: if the document is already open, Claude is to use the existing `viewUUID` instead of displaying the file again.